A sales manager knows her pricing by heart: one usual markup, a thinner one for a long-standing account, a fatter one for rush prototypes. She has never written a configuration file and doesn't want to start.

The `onboarding` skill in the Claude for Manufacturing plugin tells Claude to ask about margin in plain language, and supplies the wording: "What margin do you usually quote at, and is there any customer or kind of job where it's different?" Claude then records a default plus `by_customer` and `by_job_type` overrides in the `MFG_MARGIN_RULES` JSON shape. Her usual figure becomes the default, the long-standing account goes under `by_customer`, and rush prototypes go under `by_job_type`. The skill's instruction on the format is direct: "Never ask anyone to write JSON." She only answers the question in her own words.